**Q: I opened a civil element chart from the /claim-chart skill and some cells are red. I assume red means the other side disputes that element?**

That's mistaken. In civil mode, the /claim-chart skill from the litigation-legal plugin in Anthropic's claude-for-legal repository uses red for the `gap` state. A `disputed` element is yellow, a color it shares with `partial`. The remaining two colors are white for `supported` and orange for `needs-discovery`. The full scheme, then, is white for `supported`, yellow for `partial` or `disputed`, orange for `needs-discovery`, and red for `gap`. The skill also says a gap does not mean the case is over: it is a lead that discovery, a declaration or an expert report can close.